**Is there a look-but-don't-touch option for Security Center?**

*Manager wants to follow progress on the claude.ai Security posture page without being able to change anything.*

Use a custom role with **Can view** selected in the **Security posture** row of its **Admin permissions** tab. A member whose access comes from that setting can see the page but cannot attest, clear an attestation, or turn the page off and on.

Read-only limits actions, not visibility of comments. Your manager will see every comment that the page displays to an Owner, including those saved by other members and those saved before access was granted.

The custom role takes effect on this page only if the manager's role type on the Members page is **Custom**. Organizations on a HIPAA-ready Enterprise plan don't have the **Security posture** row.